**`thinking_redacted` on text blocks**

`thinking_redacted` is a boolean on `text` blocks in the Claude Compliance API's Get chat messages response, defaulting to false. It is true when content enclosed in the assistant's internal-reasoning tags, or the tag markup itself, was removed from `text` during export. Removal never occurs with the field false, and human messages always have it false.